**`traceparent`, `tracestate` and `baggage` in MCP `_meta`**

`traceparent`, `tracestate` and `baggage` are three keys of the `_meta` field in the Model Context Protocol (MCP). They are used for OpenTelemetry trace context propagation. The 2026-07-28 revision of the MCP specification documented the conventions for these keys as one of its minor changes relative to the 2025-11-25 revision, under proposal SEP-414.